"Don't ask again" in Claude Code creates an allow rule, and version 2.1.323 (November 12, 2026) limited when that rule gets saved. In two cases the rule was changed to last for the session only: when it looks like it holds a secret, and when it would be saved to a `settings.local.json` file that git tracks. In either case the rule is not saved.